A data analyst, Ruth, has been taking screenshots of her Claude Code conversation one screen at a time so a coworker can follow how a reporting script was rewritten. Twelve images in, she is only halfway through.

A share link replaces the screenshots for a Claude Code cloud session or Remote Control session. The steps are:

1. Check the session for sensitive content first, since recipients can read tool calls, file contents and command output.
2. Select **Share** at the top of the session.
3. Choose **Team** or **Public**, whichever the plan offers. Enterprise and Team plans offer **Team**; Max, Ultra and Pro plans offer **Public**.
4. Select **Copy link**.
5. Send the link.

If Ruth's check turns up something her coworker shouldn't see, she leaves the visibility at **Private** instead.